An engineer at a language school wants still images from an online lesson to illustrate a course handout. She has frames arriving from the Zoom Windows Meeting SDK as `YUVRawDataI420` objects, which keep brightness (Y) and color (U, V) in separate planes, and she needs ordinary picture files.

The raw video capture guide in the Zoom plugin for Claude uses OpenCV. It packs the planes into one single-channel matrix that is one and a half times the frame's height, converts to BGR, and writes a PNG:

```cpp
cv::Mat yuvImage(height + height/2, width, CV_8UC1);
memcpy(yuvImage.data, data->GetYBuffer(), width * height);
memcpy(yuvImage.data + width * height, data->GetUBuffer(), width * height / 4);
memcpy(yuvImage.data + width * height * 5/4, data->GetVBuffer(), width * height / 4);

cv::Mat bgrImage;
cv::cvtColor(yuvImage, bgrImage, cv::COLOR_YUV2BGR_I420);

std::string filename = "frame_" + std::to_string(frameNumber) + ".png";
cv::imwrite(filename, bgrImage);
```

Y starts at offset 0 and U at `width * height`. V begins at `width * height * 5/4` because it follows Y and the quarter-size U plane.